Writing a million tokens for one hour costs $16 on Claude Fable 5.2 and on the limited-availability Claude Mythos 5.2, $10 on Claude Opus 5, $4 on Claude Sonnet 5.6 and $2 on Claude Haiku 4.5. The 5-minute writes cost $10, $6.25, $2.50 and $1.25 respectively, against base input prices of $8, $5, $2 and $1. Hits on cached content cost $0.20, $0.50, $0.10 and $0.10. These per-million-token amounts are the Claude API prompt caching prices for those models.